With the SDK tool runner (beta), which executes the tools that Claude calls, a tool's result takes one of two forms: a string, or content blocks. The content blocks can be text, image, or document blocks, which means a tool can hand back multimodal results. Which form a tool returns depends on the tool signature of the particular Anthropic SDK in use.